A wind-farm modeling agent on Claude Mythos 5.2 launches long simulations with async tools, whose calls can still be running as the conversation continues. The Claude API has compacted the history at a token threshold, and the developer asks which parts of the stored conversation must still be sent unchanged.

Claude Mythos 5.2 has preserved thinking, so a prefix check compares what precedes each thinking block with what its signature recorded. After a threshold compaction block, that comparison gets narrower: it covers `system`, `tools`, and only the messages from that block on.

Async tools add two items from earlier in the history. The API also compares each tool call that was still running at the compaction block, along with that call's last result before the block. A simulation in progress at that point must keep both exactly as they were. On-demand compaction has separate conditions.